**`Edit|Write` matcher on `PostToolUse` (Claude Code hooks)**

`Edit|Write` is a hook matcher that selects exactly two Claude Code tools, Edit and Write. Because the value holds only letters and a pipe, it is read as a list of exact tool names. Placed under the `PostToolUse` event in a JSON settings file, with a handler of type `command`, it runs a lint script only when Claude has edited or written a file.

```json
{
  "hooks": {
    "PostToolUse": [
      {
        "matcher": "Edit|Write",
        "hooks": [
          {
            "type": "command",
            "command": "/path/to/lint-check.sh"
          }
        ]
      }
    ]
  }
}
```